**Recognizing a browser action in a Claude API tool call**

To tell which browser action a tool call requests, read two of its fields: `toolset_name`, which equals `"browser"`, and `name`, which holds the action, for example `get_page_text`, `form_input`, `find` or `file_upload`. The arguments sit in an `input` object, and the call's `id` is a string made of letters, digits, underscores and hyphens (`^[a-zA-Z0-9_-]+$`). The Claude API's beta Messages reference defines these calls as blocks whose `type` is `"tool_use"`.

```json
{
  "type": "tool_use",
  "id": "example-id-2",
  "input": {},
  "name": "get_page_text",
  "toolset_name": "browser"
}
```